`plan` and `code` are the two session modes that a link can pre-select when it opens a new Claude Code session in the Claude mobile app on iOS or Android. The choice takes effect only when the person's plan offers that mode; otherwise the app ignores it. On accounts that have access to Claude Code, either value goes into a `claude://code/new` link through the optional `mode` parameter.

```
claude://code/new?mode=code
```